**Access reviews and least-privilege enforcement for identities in Claude**

Access reviews and least-privilege enforcement in Claude can cover three kinds of identity: human, non-human, and agent. Linx Security governs access across all three and adds visibility and risk detection. Its integration uses the Claude Compliance API, which Anthropic makes available to Claude Platform customers and Claude Enterprise plans. In a Claude Enterprise organization, the Primary Owner alone can enable that API, after which an access key is created and the security platform is connected.